**Decision guide: where to run Claude Opus 5.6 and Claude Sonnet 5.6**

Features differ between provider platforms, and for Claude Opus 5.6 and Claude Sonnet 5.6 the endpoint or hosting option matters too. Start from the cloud you plan to use.

**You are on Microsoft Foundry.** Foundry has two hosting options, Hosted on Anthropic and Hosted on Azure. Claude Sonnet 5.6 comes with both. Claude Opus 5.6 is offered as Hosted on Anthropic only, so a plan that requires Hosted on Azure cannot use it. The option also affects some tools: Hosted on Azure has only the basic `web_search_20250305` version of web search.

**You are on AWS.** Two distinct platforms carry the Amazon name.

- *Amazon Bedrock* serves both models on the `bedrock-runtime` endpoint alone, unless the docs add Mantle. Read what that endpoint lacks before designing around a feature, because its limitations determine what these models can do on Bedrock.
- *Claude Platform on AWS* is run by Anthropic with same-day parity. Its availability is separate from Bedrock's: web fetch, for instance, is generally available there and unsupported on Bedrock.

**You are on Google Cloud.** Confirm which offering you mean. Google Cloud Vertex AI appears in Anthropic's docs under the name "Claude Models on Google Cloud (Google managed)". The "(Anthropic managed)" variant, "Claude Models on Google Cloud (Anthropic managed)", is a different offering whose features are described separately, so the Vertex AI listing is not the place to check it. Vertex AI has its own limits, such as web search in the basic `web_search_20250305` version only, with no `_20260209` dynamic filtering.